**Briefing: Asana's partnership with Anthropic**

*Subject.* Asana, an enterprise work management platform, built its Asana AI offering on Claude. This briefing follows Anthropic's customer story on the company.

*Selection.* When Asana chose a provider of a large language model (LLM), it had two requirements. The provider had to share Asana's commitment to ethics, transparency and trust, and it had to deliver cutting-edge technology. Asana partnered with Anthropic. Paige Costello, Head of Product for AI at Asana, described the fit this way: "Asana and Anthropic have pursued the same goals since the beginning."

*Integration route.* The technical work came through collaboration in Anthropic's Early Access Programs. In that collaboration, Asana integrated Claude into the Work Graph®, its proprietary data model.

*Effect on development speed.* The customer story says that the partnership accelerated Asana's AI capabilities. Eric Pelz, Head of Technology for AI at Asana, put it in terms of engineering time: "What's cool about AI now is doing things we thought would require years of engineering effort, in just a few weeks with a small team; it's catalyzed how fast we can build features to help our customers."

*Work with customers.* Asana treats its customer relationships as strategic partnerships in which products are shaped collaboratively. That approach extended to its AI implementation. At the time of the story, Asana was running beta programs to explore custom workflows, proactive insights and process improvements.